"If a clause is ambiguous, ask the senior model." That line sits in the system prompt of every worker in a freight contract comparison tool, where a coordinator assigns one carrier's contract to each worker. No worker has ever followed it.

They cannot. In Claude Managed Agents (beta), the senior model is the advisor, set in the `advisor` member of the `multiagent` block, and only the session's primary thread consults it. Subagents on the roster have no access.

The advisor is not a roster agent, so the coordinator's delegation tools do not reach it either. It is invisible to `list_agents`, and `send_to_agent` cannot message it.

A workable design changes the workers' instruction: they send the ambiguous clause to the coordinator as a question or in their report. The coordinator runs on the primary thread, so it can consult the advisor mid-turn and send a follow-up to the worker.